**How far does a `DELETE` reach in the Claude Skills API?**

The path sets the target. A `DELETE` that stops at the skill's ID is aimed at the skill, while one that continues through `/versions/` to a version value is aimed at that one version. For a skill `skill_abc123` with a version `1`:

```http
DELETE /v1/skills/skill_abc123/versions/1
DELETE /v1/skills/skill_abc123
```

The upper request deletes version `1` and is known as DeleteVersion. The lower request deletes the skill and is known as DeleteSkill. Each needs an API key and `anthropic-version`, but no beta header.